While reconciling the ledger in TRES Finance, an operations clerk finds a manual transaction that nobody remembers typing in. It appeared when a teammate recorded a new market value for a token. The explanation is in how reevaluations work: a reevaluation adjusts the fair market value of inventory lots, and creating one also creates a manual transaction that represents the adjustment in the ledger. The tres-cost-basis skill in the TRES Finance plugin for Claude Code tells Claude to always confirm with the user before creating a reevaluation and to inform them of this side effect. The link also holds on removal. If the reevaluation was a mistake, deleting it by its ID removes the associated manual transaction from the ledger too.

```graphql
mutation DeleteReevaluation($reevaluationId: Int!) {
  deleteReevaluation(reevaluationId: $reevaluationId) {
    status
  }
}
```